`client.organization.users.list(email=...)` begins the Admin API offboarding of an employee leaving a Claude Enterprise organization. This Python SDK lookup, which needs `read:members`, returns the member's `id`:

```python
client = anthropic.Anthropic()

users = client.organization.users.list(email="departing@example.com")

for user in users:
    print(f"{user.id}: {user.email} ({user.role})")
```

Pass that `id` to `DELETE /v1/organizations/users/{user_id}`, which needs `write:members`, to remove the member. Any seat they held returns to the pool. Members holding administrative roles cannot be removed through the API.